Six agents power a community theater network's box office, volunteer roster and newsletter tools on self-hosted Claude Managed Agents. The developer wants automated review for four of them today and expects to add the other two next quarter, ideally without redoing the whole setup.

Risk detection supports this, because it reviews only the agents that are selected, and the selection can change. The first choice comes during setup: on the console's **Risk detection** page, click **Turn on risk detection**, then uncheck the agents to leave out. Clicking **Turn on for all agents** afterward starts the first check immediately, which sends recent session content to the inference provider in calls billed to the network.

Next quarter, the developer returns to the same page, clicks **More actions** (⋯), and then clicks **Select agents** to change which agents are reviewed.